**Q:** This one has me puzzled. I pushed `sshClientPath` as `%LOCALAPPDATA%\Programs\Git\usr\bin\ssh.exe` with our deployment tool, but Claude Desktop on Windows reports a path under `C:\Windows\System32\config\systemprofile`. Where did that come from?

**A:** Your deployment tool expanded the `%LOCALAPPDATA%` variable when it wrote the value. A path in another account's folder, such as `C:\Windows\System32\config\systemprofile`, is the sign of that. For a per-user OpenSSH client (Claude Desktop 4.4212.0 or later), machine policy at `HKLM\SOFTWARE\Policies\Claude` must hold the path unexpanded, as a `REG_SZ` value and not `REG_EXPAND_SZ`. Write the value again, then read it back from the registry and confirm that it still starts with `%LOCALAPPDATA%\`. Have users quit and reopen Claude Desktop afterwards, because a running app can keep using the old client.